**Q: So I switched my laptop from one Claude account to another, and Remote Control quit on me. Then in the desktop app it came up without the older messages. Are those two things connected?**

Both come from one change in Claude Code 2.1.340, released December 8, 2026. First, Remote Control was changed to stop when the computer signs in to a different account, which explains why it quit. Second, in the desktop app, Remote Control was changed to start without earlier messages that belong to another account. Messages belonging to your first account are therefore left out when Remote Control starts under the second.